"Help me debug cold starts in my Lambda function" and "Build a durable function workflow with retry and checkpoint logic" are sample requests for Claude. So are "Set up an EventBridge rule to route events to my Lambda", "Deploy my serverless app using SAM" and "Create a new Lambda function triggered by an SQS queue". None of them names a skill, because activation happens automatically from context. These examples come from the listing for AWS Serverless, a plugin in the Claude plugin marketplace.